Which credential should a new backend use? A laundromat chain is writing the service that launches its machine-repair triage agent, and the quickest route is to borrow whatever key is already in the team's password manager.

For an application that authenticates to the Claude API to run Claude Managed Agents (beta), the recommendation has an order. Where you can, use Workload Identity Federation, with a rule that is enabled in one workspace only. Where federation isn't possible, fall back to an API key scoped to one workspace. Either way, the triage service's access is tied to a single workspace.

The chain should therefore check whether federation is workable before issuing a key. One caution applies on Claude Models on Google Cloud (Anthropic managed): learn how access works through Google Cloud IAM before relying on workspaces to limit access.